`mkdir -m 700 agent-identity`, run at the top of the extracted archive, makes the directory for the key that signs agent identity tokens in self-hosted Claude Managed Agents. A second command generates a 2048-bit RSA key in it:

```bash
mkdir -m 700 agent-identity
openssl genpkey -algorithm RSA -pkeyopt rsa_keygen_bits:2048 -out agent-identity/signing-key.pem
```

Repeating key creation and publication can overwrite the key and cause receivers to refuse tokens. To avoid a key file, use `key_secret` (your secret manager) or `kms_key` (AWS KMS or Google Cloud KMS).